**The "bug" example of poor chunking**

The "bug" example in the Claude Academy course "Claude with Amazon Bedrock" shows how poor chunking harms a RAG (Retrieval Augmented Generation) pipeline. Chunking means dividing a document into pieces for retrieval. The document in the example has one part on medical research and another on software engineering. A user asks, "How many bugs did engineers fix this year?" With badly formed chunks, retrieval can return the medical research chunk, simply because that text uses the word "bug" in a different context.